**I keep hearing that IFS Nexus Black has an assistant for field engineers that runs on Claude. Is that right, and what is it called?**

Yes, that's right, and the product is called Resolve. It is the flagship product of IFS Nexus Black, which makes AI-powered software for industrial companies. Resolve is an AI assistant built on Claude, and it works alongside engineers where they do their jobs: on transmission poles, in engine rooms and out in the field. Anthropic's customer story calls Resolve the first major product to come out of IFS Nexus Black's work with Anthropic, and it says that the applications will continue to extend beyond emergency response and manufacturing.